David Soria Parra, Sambhav Kothari and Den Delimarsky were named together as Leads of a Model Context Protocol (MCP) working group in a changelog entry dated 2026-09-22. The entry recorded the initial draft of a charter covering MCP's shared infrastructure and automation, and each Lead's term was given as Initial. The charter was that of the MCP Infrastructure Working Group.